Before choosing a model to guide her bike-shop repair-booking agent, a solo developer wants to loop over every candidate and compare results. The agent runs on Claude Sonnet 4.6 (`claude-sonnet-4-6`).

The Claude API's advisor tool (beta, header `advisor-tool-2026-03-01`) lets that executor model consult an advisor model mid-generation. In a Messages API request, the advisor's ID goes in the `model` field of the `advisor_20260301` tool definition. Sonnet 4.6 accepts 17 advisors, itself included, and an invalid pair returns a `400 invalid_request_error`. As a Python list:

```python
advisors = [
    "claude-mythos-5-2", "claude-fable-5-2",
    "claude-mythos-5-1", "claude-fable-5-1",
    "claude-mythos-5", "claude-fable-5",
    "claude-opus-5-6", "claude-opus-5-5", "claude-opus-5",
    "claude-opus-4-8", "claude-opus-4-7", "claude-opus-4-6",
    "claude-sonnet-5-6", "claude-sonnet-5-5", "claude-sonnet-5",
    "claude-sonnet-4-6", "claude-haiku-5-5",
]
```

Covered Models such as Claude Opus 5.6 require 30-day data retention even as advisor, unless the organization qualifies to use them with zero data retention. Otherwise the request fails.